An architecture firm's employees use a Claude tool that drafts project briefs. Its organization already has Legacy zero data retention (Legacy ZDR), and the firm only wants to use supported Covered Models, the models that require data retention, under it. Midway through setup, the developer reaches a page of terms that the firm hasn't decided to accept and worries that leaving will discard her answers.

On Claude Platform, she can get just the data retention exemption. When the Verification Portal shows the Enterprise Frontier Safeguards (EFS, in beta) terms, she clicks **Finish without terms**. If that button is absent, she clicks **Cancel**.

Either button preserves the use that she marked, so eligible organizations marked **Internal use** receive the exemption. Neither button creates a new organization. The firm can still accept the EFS terms at a later date.